Before a ski resort launches its guest assistant, a QA engineer wants to check that answers credit the right page. Running the whole retrieval pipeline for each check is slow, and its output shifts between runs.

The Claude Messages API accepts `search_result` blocks (citable text with a source and a title) as top-level content in a user message, with no tool call involved. That suits testing citation behavior with known content:

```json
{
  "role": "user",
  "content": [
    {
      "type": "search_result",
      "source": "https://resort.example.com/lifts",
      "title": "Lift Hours",
      "content": [{ "type": "text", "text": "The gondola opens at 8:30." }],
      "citations": { "enabled": true }
    },
    { "type": "text", "text": "When does the gondola open?" }
  ]
}
```

The engineer then checks the `source` and `title` in the returned citation. The same method fits results that are already fetched and jobs that process multiple results at once. It doesn't work in Managed Agents, which accepts search results only in tool results.